By the end of a shift, a factory quality-control agent on Claude Fable 5.2 has called its camera tool hundreds of times, and every result holds a picture of a molded part. The developer plans a loop that blanks out results older than twenty calls.

That loop would backfire. Claude Fable 5.2 has preserved thinking, so when your own code clears content that was already sent, the thinking after it turns invalid and the request can get a 400 error.

Context editing is the Claude API feature for this job. It clears old tool results later in a conversation, images inside them included, while the stored history stays as it was sent. Two things go on the request: a `context_management` parameter with an edit of type `clear_tool_uses_20250919`, and the beta header `context-management-2025-06-27`. With both in place, the home-made loop can be deleted.